Postmortem notes at a ferry-booking company quote event IDs from agent runs, and each reader then hunts through a long session to find the moment in question. With Claude Managed Agents (beta), the notes can link straight to it: a session URL with this suffix opens the Claude Console session viewer at that event.

```
?event={event_id}
```

Engineers who work in a terminal have a second shortcut, through the `ant` CLI:

```
ant beta:sessions connect
```

That command can open the same session viewer from the command line, or it can follow the session in the terminal itself. Both shortcuts are alternatives to picking the session from the Sessions page at `platform.claude.com/sessions`. The viewer is accessible only to Developers and Admins, so links in the notes are useful to readers with those roles.